Reviewing Java code that streams an automated Claude tool loop, look for a close on every turn. The beta tool runner's `streaming()` method, called on a `BetaToolRunner`, hands out one `StreamResponse<BetaRawMessageStreamEvent>` per turn, and each one should be closed once its events have been read through `stream.stream()`. A `try` block placed inside the `for` loop does the closing.

```java
for (StreamResponse<BetaRawMessageStreamEvent> stream : runner.streaming()) {
    try (stream) { // closes this turn's response
        stream.stream().forEach(event -> IO.println("event: " + event));
    }
}
```